Use a separate organization when you want to try out your own encryption key on Claude Enterprise. Every user is affected, because certain features get switched off or altered, and the organization can neither drop the key nor swap in another. Deletion of the key puts the protected data beyond Anthropic's recovery. These consequences come with adding a customer-managed encryption key (CMEK), such as a Google Cloud KMS key.